**Q: I'm new to this. Apart from individual to-do items, can Claude help organize my Taskaid lists and my daily plan?**

It can work with both. Taskaid is a personal workspace for task management and day planning, and with it connected, Claude can read your lists along with their notes. Claude can also create a list, rename a list or change a list's note. For day planning, Claude can read the plan for a day, write it or edit it. You could ask Claude to create a list called "House move" with a note, then write tomorrow's plan. Be aware that a save can replace a note or a day's plan, even though no Taskaid tool deletes anything.